**Compaction events in integration logs**

Compaction deserves an explicit name in the logs of a Claude API integration that uses preserved thinking. On models with that feature, including Claude Fable 5.2, Claude Mythos 5.2 and Claude Sonnet 5.5, thinking blocks are validated against the conversation prefix: the system prompt, the tools and the earlier messages. History is otherwise meant to be append-only. The log should identify compaction as the one sanctioned boundary at which the prefix legitimately changes.